Helene is writing a thin HTTP wrapper for her team's administrative tooling. She is defining the function that fetches the token issuers of their Anthropic organization and must decide which request headers are mandatory arguments and which callers may skip.

For List Federation Issuers (`GET /v1/organizations/federation_issuers`, among the beta organization endpoints of the Claude API), two headers are optional. The `anthropic-version` header is a string, such as `2026-10-21`. The `anthropic-beta` header is an array of AnthropicBeta values. Her wrapper can treat both as optional arguments.

Authentication is required. The endpoint needs an OAuth access token with the `org:admin` scope, sent as `Authorization: Bearer` followed by the token, and it does not accept Admin API keys. Helene can get the token from `ant auth login --scope org:admin` or a workload identity federation rule.